**`"default"` mode: the API picks the fallback model**

The `"default"` mode of the Claude API's `fallbacks` parameter hands the choice of fallback model to the API. After a refusal, the API itself selects the model on which to retry the request, following Anthropic's recommendation for that refusal category. Anthropic says this means developers don't have to choose models or write retry logic. The mode was announced in beta on July 24, 2026, and a refusal in a category without a recommended fallback still stands.